When the lifts close for the season, a ski resort's developer wants to put the snow-report agent job on hold, then resume it in winter and trigger it by hand after big storms. His access checklist has one line for all of this: "edit rights."

Claude Models on Google Cloud (Anthropic managed) calls the job a deployment, and edit rights, the IAM permission `deployments.update`, authorize only `POST /v1/deployments/{deployment_id}`. Each control action is checked separately:

```
deployments.pause    POST /v1/deployments/{deployment_id}/pause
deployments.unpause  POST /v1/deployments/{deployment_id}/unpause
deployments.run      POST /v1/deployments/{deployment_id}/run
```

The checklist therefore needs three more lines. Pausing and resuming are distinct, so holding `deployments.pause` says nothing about `deployments.unpause`. A caller that lacks the permission for a route gets HTTP 403 from Google Cloud. The predefined roles `roles/claude.user` and `roles/claude.admin` include all three along with `deployments.update`, and `roles/claude.viewer` includes none of them.